**My ads are eating budget and I can't tell what's going wrong. What kind of troubleshooting do people do with the Windsor.ai paid media plugin for Claude?**

The Claude marketplace listing for Windsor.ai for Paid Media describes three diagnostic uses. First, people find the search terms that waste spend and add them as negative keywords, which are terms excluded from triggering ads. Second, they look into why a campaign is limited by budget or why an ad is not running. Third, they spot tired creatives from frequency, a measure of how often the same people see an ad. For wasted spend in particular, the plugin reports search terms for Google Ads, Microsoft Ads and Amazon Ads, and it can add or remove negative keywords in Google Ads.